A job that reads half of a local session's messages, saves its position and comes back two days later cannot pick up where it stopped. On the Claude Platform Compliance API, the saved `page` cursor expires 24 hours after the walk began, a walk being one pass through the pages. The job has to start over with no `page` parameter, and it will not see messages that left the retention period during the gap. The endpoint with this rule is `GET /v1/compliance/apps/sessions/local/{session_id}/messages`, which serves sessions run on users' machines.